Changing the OAuth secret for a Model Context Protocol (MCP) server already configured in Claude Code, or adding a missing one, can't be done at sign-in. Neither `/mcp` nor `claude mcp login` asks for a secret or checks the `MCP_CLIENT_SECRET` environment variable, as both rely on what is stored. The secret is accepted only at add time. Run `claude mcp remove <name>`, then re-add the server with the same `--scope` and the `--client-secret` flag.